**Q: A colleague told me Salesforce shipped more code with Claude Code and its incident count went down too. Is that right?**

Yes, going by the figures Salesforce reported. Anthropic's "The enterprise guide to securing coding agents," dated November 23, 2026, says that after standardizing on Claude Code across its engineering organization, Salesforce reported 79% more pull requests merged per developer and 5% fewer total incidents. The first number is measured per developer, while the second counts total incidents. The guide gives Salesforce as an example of its point that at many leading enterprises, coding agents are not only writing code and opening pull requests but also reviewing, testing, and merging it.